Bea teaches an evening coding class, and one student's laptop acts unlike the rest. He types the command meant to bring over his configuration, and an ordinary interactive session opens, as though he had asked Claude about the word "import".

This matches older Claude Code behavior. Before v2.1.222, running `claude import` in a build with the import flow turned off treated `import` as a prompt and started an interactive session. From v2.1.222, the command exits with code 1 and prints:

```text
`claude import` is not yet available in this build. Run `claude` and use /mcp or edit ~/.claude/settings.json directly.
```

In both cases the import flow is off. The student can configure Claude Code himself by adding MCP servers with `claude mcp add` and creating his `CLAUDE.md` files, skills and commands, and subagents.